**Q: What web search settings can I read for each agent via Terraform?**

The Anthropic Terraform provider's `anthropic_beta_agents` data source exposes them in the block `items.tools.agent_toolset_20260401.configs.web_search`. It has five attributes, all read-only:

- `allowed_domains` is a List of String.
- `blocked_domains` is also a List of String.
- `enabled` is a Boolean.
- `permission_policy` is a nested block that gives the permission policy for tool execution.
- `user_location` is a nested block that gives the approximate user location for search result localization.

The block sits inside `items`, the list of agents that the data source returns. The provider is beta pre-release software, and breaking changes may require updates to your configuration.